**Q: I barely know my brother-in-law, so I have nothing to tell Claude about him. Is it useless for this one?**

Not at all. When you're drawing a blank on someone, switch roles and let Claude ask the questions. Ask it to interview you about him:

"I'm completely stuck on my brother-in-law. I don't know him that well and I never know what to get him. Can you interview me about him? Ask me questions that might help surface a good gift idea."

This can work because the right gift sometimes surfaces when you're prompted to think about a person differently. You don't need a finished description of him to begin, since Claude's questions drive the conversation.